# Design note: absent, null and zero in a Claude analytics table

This note covers how to store rows from List User Activity, the Claude API endpoint `GET /v1/organizations/analytics/users`, available on Claude Enterprise plans to keys with the `read:analytics` scope. Several fields can be missing, null or zero, and those states mean different things. The loader should preserve them instead of defaulting everything to 0 or an empty string.

**`rbac_group_id`.** This tagged identifier for a role-based access control (RBAC) group has the form `rbac_group_...`. It is present only when the request grouped by `rbac_group_id`, so tables of ungrouped rows cannot depend on it. Its spelling matches the spend-limits API, which makes it the column to join on.

**`rbac_group_name`.** The display name accompanies the ID when name resolution is available. Deleting a group, or a failure to resolve its name, makes it null. Store it as a nullable label and keep `rbac_group_id` as the primary key for group rows.

**`last_activity_date`.** The value is the latest UTC day, written YYYY-MM-DD, on which the user had counted activity inside the requested window. It describes that window only, so the table should save the request's dates next to it. The field is omitted while the organization does not have last-activity reporting enabled.

**`claude_tag_metrics.active_message_count`.** This count of qualifying Claude Tag messages in Slack follows an order of rules. Null comes first, whenever Claude Tag data cannot be read for the request. Failing that, a project-filtered row gets 0. Any other row gets null if no covered day was measured. Averages should skip the nulls, and project-filtered zeros should stay out of Claude Tag adoption figures.